**Q: Our knowledge base tripled this year and we still ship all of it in each Claude support prompt. What breaks first, and what's the fix?**

Expect pressure on three fronts: high costs, slower response times and reaching context window limits. Those are the risks of including all of your static and dynamic context in the prompt once the amount gets large.

The remedy is Retrieval Augmented Generation (RAG), which retrieves the information relevant to the current query instead of sending everything each time. For support use cases, RAG has been shown to increase accuracy, reduce response times and reduce API costs in systems with extensive context requirements. That condition matters, since the gains were shown for context-heavy systems like yours. Anthropic's RAG recipe has a worked example: https://platform.claude.com/cookbook/capabilities-retrieval-augmented-generation-guide.